**The `dump_funcs` dispatch table**

`dump_funcs` is the type-keyed dispatch table in toml 0.10.2's encoder. In run1-toml, the first dogfood run of Anthropic's code-migration-kit-with-claude-code, the rulebook-guided Translation A kept it as a map that subclasses mutate:

```ts
Map<string|Function, DumpFunc>
```

Translation B, the scratch baseline, restructured it into a `switch` in `dumpValue`. That forced B to delete `TomlNumpyEncoder` and to weaken `TomlPreserveCommentEncoder` to duck typing. The difference report ruled "rulebook right" (row 8) and took those losses as demonstrating that the table is "structural, not stylistic".